**`...Exception` names that Java and PHP have in common**

`BadRequestException`, `PermissionDeniedException`, `NotFoundException`, `UnprocessableEntityException`, `RateLimitException` and `InternalServerException` exist in both the Anthropic Java SDK (`com.anthropic.errors.*`) and the Anthropic PHP SDK (`Anthropic\Core\Exceptions\*`). In that order they represent Claude API statuses 400, 403, 404, 422, 429 and 500 or higher. The overlap stops at two failure types. Java names the 401 class `UnauthorizedException` where PHP uses `AuthenticationException`, and Java's network class is `AnthropicIoException` where PHP has `APIConnectionException`.